An agency account coordinator started one ad and one large batch of ads before lunch, then closed his terminal. Now he wants to know whether they finished and to collect the files.

The QuickDesign CLI's `ad-creator` group has separate commands for each kind of job. For a single ad, `status <requestId>` checks once and `wait <requestId>` resumes polling. For an Advantage+ batch, the 16-concept job started by `advantage-plus`, `batch-status <batchId>` checks once, while `batch-wait` resumes polling and downloads every completed concept into the directory given with `-o`. Both waiting commands accept `--timeout`.

```bash
quickdesign ad-creator status <requestId>
quickdesign ad-creator wait <requestId> -o <path>
quickdesign ad-creator batch-status <batchId>
quickdesign ad-creator batch-wait <batchId> -o ./ads
```